`cache_control` markers set the breakpoints for prompt caching in the Claude API, but they matter less than the order of the prompt's content. Caching is a prefix match, so stable content has to come ahead of content that changes. With the ordering right, most caching works for free. With the ordering wrong, no amount of `cache_control` markers will help.